# Postmortem: outdated build images blocked the MCP helper rollout

**Summary.** We adopted the Anthropic SDK's client-side MCP helpers, functions that convert Model Context Protocol (MCP) types to Claude API types, in a Python worker and a Java gateway. The rollout stalled because both build images ran language versions below what the helpers require.

**Cause.** The Python image was on 3.9 and the Java image on 8. The Python helpers come in the `mcp` extra, which requires Python 3.10 or later. The Java helpers come in `anthropic-java-mcp`, which requires Java 17 or later. The Java gap went unnoticed because the base Anthropic Java SDK supports Java 8, so the gateway had never needed a newer JDK.

**Python fix.** We raised the image to 3.10 and installed the extra:

```bash
pip install "anthropic[mcp]"
```

The worker imports its helpers from `anthropic.lib.tools.mcp`:

```python
from anthropic.lib.tools.mcp import (
    async_mcp_tool,
    mcp_message,
    mcp_resource_to_content,
    mcp_resource_to_file,
)
```

`async_mcp_tool(tool, mcp_client)` prepares an MCP tool for `client.beta.messages.tool_runner()`. `mcp_message(message)` converts a prompt message. `mcp_resource_to_content(resource)` yields a content block, and `mcp_resource_to_file(resource)` yields a file object for upload.

**Java fix.** We moved the gateway to Java 17 and listed the base SDK and the helper artifact together in Gradle:

```kotlin
implementation("com.anthropic:anthropic-java:3.27.0")
implementation("com.anthropic:anthropic-java-mcp:3.27.0")
```

The one remaining Maven project needs the equivalent pair of dependencies: `groupId` `com.anthropic`, `artifactId` `anthropic-java` and `anthropic-java-mcp`, each at version `3.27.0`.

**Follow-up.** The dependency review now asks for the version requirement of the helper package separately from that of the base SDK.